A research assistant for grant writers triggers its history summary only when the context window is nearly full. That seemed efficient, but now the chat continues while the summary is written, and the writers often paste long passages during those moments.

The trigger has to fire earlier. In background compaction, a Claude Platform beta (header `compact-2026-09-04`, select models), the compaction request asks for a summary while the conversation proceeds on its full history. Nothing shrinks until the swap, when the returned compaction block replaces the summarized messages. Every turn before that point makes the full history longer.

The developer should therefore start the compaction request while the context window still has space for whatever turns come in during the wait. For this app, that means lowering the threshold enough to fit the passages writers tend to paste while a summary is on its way.